`caller` links a nested web search to the code execution call behind it. The field is carried by each nested `server_tool_use` and `web_search_tool_result` pair when a Claude API search runs through dynamic filtering, where Claude's code filters results before they reach the context window. These responses contain the code execution tool's result blocks too. Dynamic filtering needs `web_search_20260209` or later, with Claude 4.6 and later models or Claude Mythos Preview. Microsoft Foundry and Claude Models on Google Cloud (Google managed) offer only `web_search_20250305`, without it.